**I don't know where my app's score can improve. What should the first rounds try?**

*My instinct with `/claude-api hillclimb` is to keep polishing the system prompt from round one, since that's the part I know best.*

Spread the early rounds out instead. The example approach for an eval hill-climbing loop uses them to find where the headroom is, meaning which part of a Claude-powered app has the most room to move the score. It does so by trying different levers: the tool descriptions, the system prompt and the `effort` setting. The system prompt is one candidate among three. Since that approach makes one change per round and reruns the full eval set, each early round shows you how much a single lever matters.